# Comparison: four `display` values in a Claude API stream

The thinking `display` setting changes what a streaming client sees inside a thinking block, but the block's frame stays the same. It starts empty:

```sse
event: content_block_start
data: {"type":"content_block_start","index":0,"content_block":{"type":"thinking","thinking":"","signature":""}}
```

Next come `thinking_delta` events, then exactly one `signature_delta`, then `content_block_stop`. A `redacted_thinking` block, which holds encrypted data without text, follows another pattern: all of it is in `content_block_start`, and an estimated token count may come afterward.

| Client goal | `display` | Payload of `thinking_delta` |
| --- | --- | --- |
| Show the key ideas of the reasoning | `"summarized"` | Summary text |
| Show no thinking text | `"omitted"` | An empty string, in one event or more |
| Show progress updates only | `"updates"` | Text for progress update blocks; an empty string for reasoning blocks |
| Show titles | `"titles"` | One thinking title per event that has text |

## Timing of summaries

Whether `"summarized"` text flows during the thinking or lands after it is a property of the model. Claude Opus 5.6 and Claude Sonnet 5.6 send each block's summary once that block's reasoning ends, so expect a pause with no text. A summary from Claude Opus 4.6, Claude Sonnet 4.6, Claude Opus 4.5 or Claude Haiku 4.5 has more detail in its first few lines than in the remainder.

## Irregular deltas

The stream handles content in batches, so a large piece of thinking text may land between small pieces. An empty `thinking_delta` says nothing about the block overall, because the same block can still carry text in other events.